**Q: Our Azure admin is creating the Key Vault key for Claude's customer-managed encryption and asked me for "the org ID." Which value do I send, and where is it?**

Send your Anthropic organization ID, which is a UUID. Leave off the `org_` prefix and write it in lowercase. Whoever creates the Azure Key Vault key for customer-managed encryption keys (CMEK) needs this value, because it goes into the key's organization tag, `anthropic-org-<ORGANIZATION_UUID>=true`.

You can copy the ID from either of two places. In the Claude Console, use the Organization settings page at https://platform.claude.com/settings/organization. In claude.ai, open **Organization settings** and go to the **Organization and access** page. Your admin substitutes the bare lowercase UUID for `<ORGANIZATION_UUID>` when running the key creation command.